Whether the chart maps a patent claim or the elements of a civil cause of action, a markdown table is always part of the output, with a separate table for each claim, defense or patent claim against each target. Above it goes the work-product header, read from `## Outputs` in `~/.claude/plugins/config/claude-for-legal/litigation-legal/CLAUDE.md`. These output rules belong to the shared chassis that both modes use in the `/claim-chart` skill of Anthropic's claude-for-legal repository.